# Code Review: A One-Shot Agent in the TypeScript Claude Agent SDK

The submitted change runs a single prompt through `query()`:

```typescript
for await (const message of query({
  prompt: "Summarize the open TODOs in this repo",
  options: {
    env: { ANTHROPIC_BASE_URL: "https://gateway.example.com" },
    maxTurns: 8,
    maxBudgetUsd: 0, // meant as "no limit"
  },
})) {
  if (message.type === "result") console.log(message.subtype);
}
```

**Comment 1: `env` drops inherited variables.** This line would be correct in the Python SDK, which merges your values over the inherited environment and lets yours override. The TypeScript SDK treats `env` as a replacement for the environment of the Claude Code subprocess, so `PATH`, `HOME` and `ANTHROPIC_API_KEY` are lost. Spread `process.env` first. With no `env` at all, both languages simply inherit.

**Comment 2: a zero budget prevents the run.** Zero means "no turn limit" for `maxTurns`, exactly as if the option were unset. The spend cap `maxBudgetUsd` behaves differently: the CLI rejects `0` as an invalid amount at startup, and the session never runs. Both caps are off when unset, so delete the line.

**Comment 3: the loop needs a try block.** A turn that reaches a cap ends the run with a result message whose subtype is `error_max_turns` (turn cap) or `error_max_budget_usd` (spend cap). A single-shot `query()` yields that message and then raises.

Suggested revision:

```typescript
try {
  for await (const message of query({
    prompt: "Summarize the open TODOs in this repo",
    options: {
      env: { ...process.env, ANTHROPIC_BASE_URL: "https://gateway.example.com" },
      maxTurns: 8,
    },
  })) {
    if (message.type === "result") console.log(message.subtype);
  }
} catch (error) {
  console.error(error);
}
```